Hostinger Horizons, Hostinger's Claude-powered website builder, was used by a freelance graphic designer who described a clean, minimalist portfolio site with a shop section for selling art prints. Within minutes, Claude helped Horizons generate a fully functional e-commerce site with a product gallery and an integrated payment gateway. Dainius Kavoliunas, Head of Product for Hostinger Horizons, said: "This user was able to launch their business in a single afternoon, saving what would have been thousands of dollars and weeks of work with a traditional developer."